**Briefing: the Intuit Mailchimp plugin for Claude**

Intuit Mailchimp is a plugin listed in the Claude marketplace, where its purpose is given in three words: "Create marketing campaigns". The listing page carries an "Add to Claude" link.

The input is a set of business goals. From those goals, according to the marketplace listing, the plugin generates a data-backed omnichannel strategy, meaning a plan that spans more than one marketing channel. The listing stresses that the result includes ready-to-use layouts and is "not just the text".

Three benefits are claimed, and all three are the listing's own statements. The first concerns speed: "Go from business goals to omnichannel campaigns in seconds." The second is that the layouts help ensure brand consistency. The third is that the user is saved hours of manual work.

Sending is a separate step with its own requirement. When a campaign is ready to go out, the user either connects a Mailchimp account or creates one. That account is where the campaign assets are imported, and it is how the user reaches their audience.

The plugin lists 12 tools in total. Among them are campaign-planner, edit-campaign, apply-theme and save-to-mailchimp.